**Where do I find the profile ID after choosing No?**

*New to this. We have no approved user profile yet. While creating a workspace in the Claude Console with EFS selected, I got the end-user question and picked No. Do I now build a user profile myself, and where's the ID?*

You don't need to build one. On Claude Platform, answering **No** with Enterprise Frontier Safeguards (EFS) selected creates or selects the user profile that covers your whole application, and that profile is marked as non-promptable. Open the **User profiles** page in the Claude Console and copy its ID from there. Then wait for Anthropic's approval, which comes before test requests and real traffic. This single-profile path also requires that you hold the key and bucket.